In Anthropic's Small Business plugin, the invoice-chase skill's firm reminder example lists two structural reasons its email works. The body gives one clear payment deadline, and there is a single call to action, which is one payment link. The sample email to a fictional repeat late payer shows both together: "Please remit payment by May 2. You can pay online here: [Pay Invoice #1038 — USD 450]".